Someone switching AI assistants can carry over what the old one learned about them. A person arriving at Claude from another AI provider can bring those memories along, and a person who wants a backup of what Claude remembers, or plans to migrate elsewhere, can take a copy out. The Claude features for this are memory import and memory export. Importing is still experimental and in active development, may not always succeed, and isn't currently offered to Enterprise organizations that remain on the legacy memory experience.